**Q: Our team is split across Mac, Linux, and Windows. What's the exact shell command on each to open a Claude Code tab in VS Code?**

Every platform opens the same Claude Code extension URL, and only the launcher differs. The tab opens in the focused VS Code window, and VS Code starts first if it isn't running.

macOS:

```bash
open "vscode://anthropic.claude-code/open"
```

Linux:

```bash
xdg-open "vscode://anthropic.claude-code/open"
```

Windows PowerShell:

```powershell
Start-Process "vscode://anthropic.claude-code/open"
```

Windows CMD:

```cmd
start "" "vscode://anthropic.claude-code/open"
```

PowerShell and CMD use different commands, so pick the one for the shell you're in, and include the empty `""` in the CMD version.